**How should I phrase my comments when handing over an eval input set? "Good variety, seems fine" got bounced back.**

That note was bounced because it can't be checked. Observations about the input set for a Claude app's eval should be quantitative: counts, named cases and measured scores. A verdict like "looks reasonable" gives the app's owner nothing to confirm or dispute. Compare it with a note such as "40 inputs: 31 tagged billing, 9 tagged shipping, none about cancellations; cases 12 and 27 are duplicates." The reader can verify each claim against the cases. Comments accompany the inputs and don't replace them, so the owner still looks at the actual cases.